Telnyx AI is a plugin listed in the Claude marketplace on claude.com. According to its listing, the plugin helps troubleshoot four areas of Telnyx: messaging, numbers, voice events and AI Assistants. It does this with ten offline guides. The listing also says that Telnyx AI compares sample configurations and interprets three kinds of results, namely delivery, routing and indexing results. The plugin's marketplace page offers an "Add to Claude" link.